**Windsor.ai for CRM & Pipeline: An Overview**

Windsor.ai for CRM & Pipeline is a plugin listed in the Claude marketplace. Through Windsor.ai, it links three kinds of business data to Claude: a customer relationship management (CRM) system, advertising accounts, and Google Analytics 4 (GA4). Its stated purpose is to let a user see which campaigns their deals came from.

The plugin includes a connector called Windsor Pipeline, which connects to mcp.windsor.ai.

According to its marketplace listing, the plugin works with twelve platforms. Five are ad platforms: Meta Ads, Google Ads, TikTok Ads, LinkedIn Ads and Microsoft Ads. Six are CRMs: GoHighLevel, HubSpot, Salesforce, Pipedrive, Zoho CRM and ActiveCampaign. The twelfth is GA4.

With these sources connected, the listing says the plugin can report:

- cost per lead, cost per opportunity and cost per won deal, broken down by campaign
- closed-won revenue set against ad spend for each channel
- the funnel running from impressions to won deals
- pipeline by stage
- win rate by source

One included component, blended-revenue-analyst, works across all three kinds of data. It joins ad spend with GA4 and CRM data through Windsor.ai to show which channels and campaigns produce leads, deals and won revenue. Its measures include cost per lead, cost per opportunity and cost per won deal.